**When Claude can't read small text on screen**

Tiny labels or controls can be unreadable to Claude during computer use in the Claude Code CLI, even when they look fine to you. Make them larger inside the app itself. The reason is that Claude Code downscales big screenshots on its own before the model receives them, so Claude works from a reduced image. Computer use is the macOS capability through which Claude opens apps, clicks, types, and views the screen. Pro, Max, and Ultra plans include it, while Team and Enterprise plans have it in public beta.